Hamid's audio store sends Claude two files with each shopper's question, a returns policy and a warranty. They travel as document blocks in the user message, and he assumed that reusing them cheaply meant pasting both into the system prompt.

He can leave them where they are, because prompt caching in the Claude API also works on document blocks. He adds the `cache_control` marker to the last document and puts the question after it. In Python, with `POLICY` and `WARRANTY` holding the two texts:

```python
content = [
    {"type": "document",
     "source": {"type": "text", "media_type": "text/plain",
                "data": POLICY}},
    {"type": "document",
     "source": {"type": "text", "media_type": "text/plain",
                "data": WARRANTY},
     "cache_control": {"type": "ephemeral"}},
    {"type": "text", "text": "Can I return opened headphones?"},
]
messages = [{"role": "user", "content": content}]
```

One marker is enough for both documents, since the API caches everything from the start of the request through the marked document.